# Go/no-go checklist: server certificate CA change across Kubernetes clusters

Use this list to gate a change window for a Claude Enterprise MCP tunnel that runs in several clusters with a server certificate you supplied (`serverCertSecret` in the Helm values). Installs made with `kubectl apply` or Kustomize follow the same Helm steps. CA means certificate authority, an Owner is a claude.ai Owner or Primary Owner, and the commands assume the name `mcp-tunnel`.

**Gate 1: the old CA is identified.** The change record holds the SHA-256 fingerprint of the outgoing CA. It was taken from the `ca.crt` of the CA that signed the `tls.crt` currently deployed.

**Gate 2: the tunnel has the new CA.** An Owner has added it. No cluster receives a new server certificate until this gate is green.

**Gate 3: every cluster has the renewed certificate.** The certificate was issued from the new CA, deployed on each install, and checked using the new `ca.crt`.

**Gate 4: no pod serves the old certificate.** Run the restart in each cluster:

```bash
kubectl -n mcp-tunnel rollout restart deployment/mcp-tunnel
```

The gate passes when the rollout has ended and this listing contains no old pod:

```bash
kubectl -n mcp-tunnel get pods -l app.kubernetes.io/component=gateway
```

**Gate 5: a tool call succeeds.** Run this test of the tunnel only when all installs serve the new certificate.

**Gate 6: the old CA is revoked.** With Gate 5 passed, ask an Owner to open the tunnel's page from **Organization settings > Tunnels** and, under **Certificates**, revoke the CA that carries the fingerprint from Gate 1. A cluster still on that CA would fail requests at once, so a red Gate 4 or Gate 5 blocks this step.